Cloud platforms that offer Agent Skills follow the same details as the Claude API, with exceptions in sharing scope and in each platform's availability. Those platforms are Claude Platform on AWS, Claude Models on Google Cloud (Anthropic managed) and Microsoft Foundry. Foundry shows such an exception: only deployments hosted on Anthropic qualify, and `GET /v1/skills/{skill_id}/versions/{version}/content`, the skill version download endpoint, is not supported there. Skills are also available in Claude Managed Agents, Claude Code and claude.ai.